`ANTHROPIC_LOG=debug` sets the Anthropic Python SDK to its `debug` logging level. Beyond the line per request that the `info` level writes, `debug` also records request bodies, which means the prompts you send to Claude show up in the logs. Credentials can appear in debug output as well, so keep such logs private.

```bash
export ANTHROPIC_LOG=debug
```